Keeping delivery out of the agent makes testing easier, and a team can do that by having its orchestration layer collect `./out/launch-radar-<date>.md` and forward it to Slack. The other route to Slack is adding a Slack MCP and changing the `memo-writer` worker so that it posts once the memo is written. With neither change, the file simply lands in `./out/`, the default destination. These are the delivery options for Launch Radar, Anthropic's launch-triage template in anthropics/claude-for-legal.